**My lead says the steps to reproduce a bug matter more than anything else in an escalation. Does the customer-escalation skill agree, and how do I start writing them?**

It agrees. The customer-escalation skill in Anthropic's customer-support plugin calls good reproduction steps "the single most valuable thing in a bug escalation." Its first practice is to start from a clean state by describing the starting point: account type, configuration and permissions. The second is to be specific, writing "Click the Export button in the top-right of the Dashboard page" rather than "try to export". The third is to include exact values, meaning specific inputs, dates and IDs, instead of "enter some data".